**Our MCP tool kicks off a long batch run on an external job system. Is there a protocol feature meant for that kind of work?**

Yes, tasks. SEP-2663 (created 2026-04-27), the proposal that defines the MCP Tasks extension, names expensive computations and batch processing requests as good uses, and says that tasks map naturally onto external job APIs.

The fit comes from the shape of a task: it is a durable state machine with a server-generated ID, built for client polling and deferred retrieval of the result. Your server can answer the tool call with a task handle while the job runs, and the client fetches the outcome afterward. SEP-2663 is preserved as a historical record, and the current MCP specification governs where the two differ.